**Design ids in `quickdesign meta publish`**

Design ids given to `quickdesign meta publish`, the QuickDesign CLI command that turns designs into Meta ads, have to belong to the logged-in user. An id owned by anyone else is rejected with a 403. Video designs carry one more requirement, a thumbnail, and the QuickDesign backend resolves it automatically from the design row, the stored record of that design.